**Q: Does a self-hosted Claude Managed Agents server always talk straight to Anthropic, no matter how it's set up?**

No, that depends on the inference provider, meaning the service that answers the server's model calls. Out of the box, the provider is the Claude API, and in that configuration the server does open connections directly to Anthropic. You can configure a different provider, though, and then there is no direct connection from the server to Anthropic: the Claude API is the only provider for which one exists. Keep in mind that an indirect path can still involve Anthropic. With Microsoft Foundry as the provider, for example, Anthropic operates the model and processes the calls.